An orchestra's lone developer maintains a tour-planning assistant and has to estimate the work of adding Anthropic's safeguards. She wants to know how many stages there are and what she must have in hand first.

Setting up Enterprise Frontier Safeguards (EFS), in beta on Claude Models on Google Cloud (Anthropic managed), has three parts:

1. Add cloud resources, meaning the storage bucket and encryption key.
2. Turn on EFS for a workspace.
3. Check the setup.

Two prerequisites come before part one. She needs `roles/claude.admin` on the Google Cloud project whose organization will use EFS, and the organization itself needs access to EFS. Getting that access can change settings that can't be changed back. Using her own key adds a third requirement: customer-managed keys must be turned on for the organization. The Claude Console is opened from the Google Cloud console.